**A public agency has no shareholders or valuation. What does Anthropic accept from us instead on a vendor-link application?**

A government web page that names your agency. Public bodies applying from a software vendor's link for zero data retention or Enterprise Frontier Safeguards (in beta) supply that page and may skip three items: the finance figure, the majority owner, and the registration details. Registration details are still required from a separate legal entity, and from a government-owned or controlled lab, enterprise, or fund.

Anthropic's Verification Portal, where you apply, may ask your government agency for a business check. If it does, hold off on starting the check until you have asked your Anthropic account team or contacted support.